**Q: How do I get rid of the "Always allow" button for MCP tools in Claude Desktop on 3P?**

Set the managed-configuration key `mcpPersistentAlwaysAllowEnabled` to `false`. In Claude Desktop on 3P (third-party deployments), this boolean is labeled "Allow persistent tool approvals" and controls whether the persistent "Always allow" options are offered for MCP (Model Context Protocol) tools. Its default is `true`, so the options are offered unless an administrator disables the key. With it disabled, tool approvals are per-call or session-scoped only. The key has been available since version 1.24012.9. One limit applies: in Code, hooks and user or project allow rules still take effect when it is off.